**The HTTP status is enough to triage a failed Zoom REST API call, right?**

No. The troubleshooting checklist in the rest-api skill of the partner-built Zoom plugin, published in Anthropic's knowledge-work-plugins repository, defines the exact error as three things: the HTTP status, the Zoom error `code`, and the Zoom error `message`. All three belong among the questions to ask first. The checklist also says to list the scopes that are currently on the access token and to check whether they match the endpoint being called. A report that gives only a status leaves out the `code`, the `message` and the scope comparison.